**Q: I drafted a two-column table, idea and savings, for our Claude API cost-optimization report. A reviewer said it's missing things. What?**

The ranked shortlist needs four columns:

```
Lever | Type (free win / tradeoff) | Savings ceiling | Data source (measured / usage logs / code estimate)
```

Your draft covers the first and third. Type tells readers whether a lever lowers cost without lowering output quality (a free win, like prompt caching) or exchanges cost for intelligence (a tradeoff, like lower effort). Data source tells them where the number came from: a measurement, usage logs, or an estimate from the code. Check your savings column too. The ceiling is expressed in the unit tier that the available data supports, so it shouldn't claim more than your data can back.